Beatriz, a product manager, already imported her anthropic.skilljar.com history into Claude Academy, then remembered a course on the old site with only one module left. Her place in an unfinished course doesn't carry over, and she worries that she imported too soon to get credit. She still has two routes. She can restart the course in Claude Academy, or she can go back and finish it on anthropic.skilljar.com. The second route works even after an import: the course will show as completed in Academy, provided she finishes at least two days before the old site closes in early December.